**Fixed tool overhead by model: `auto` or `none`**

A beekeeping-log app lets users choose a model, and its developer wants a lookup table for per-request overhead. With at least one tool, the Claude API adds a billed system prompt enabling tool use. Its size when `tool_choice` is `auto` or `none`:

| Claude models | Tokens |
| --- | --- |
| Opus 5.6, Sonnet 5.6 | 285 |
| Opus 5.5, Opus 5, Sonnet 5.5, Haiku 5.5 | 286 |
| Opus 4.8 | 290 |
| Opus 4.1, Opus 4, Sonnet 4 | 313 |
| Sonnet 5 | 354 |
| Opus 4.5, Sonnet 4.5, Haiku 4.5 | 496 |
| Opus 4.6, Sonnet 4.6 | 497 |
| Opus 4.7 | 675 |

Tool definitions are extra. Opus 4.1, Opus 4, Sonnet 4 and Sonnet 4.5 are retired, except on certain cloud platforms.